**Q: What are the two letters in the header of pages from the Small Business plugin?**

Those letters are the brand mark. In the artifact style guide of Anthropic's Small Business plugin, `.brand-mark` is a two-letter monogram in the page header, with initials drawn from the business name. The guide's example business, Ridgeline Mechanical, gets "RM":

```html
<div class="brand-mark">RM</div>
```

Its styling comes from the guide's tokens, which are CSS custom properties. The letters are set in `--font-display`, the font for titles and section headers. They use the `--accent` color for text on an `--accent-soft` background, which is a tint of the accent. The monogram has the same shape on every page the plugin's skills produce.